**Reviewing a 300-line module with Anthropic's orchestration mode example. Roughly how many subtasks is sensible, and where should the cuts go?**

About ten is rarely exceeded. The granularity guidance in the description of `Workflow`, the example's tool for running subtasks as parallel agents on the Claude API, says that a focused review of a module of a few hundred lines rarely needs more than that. A broad audit of a large codebase can justify a higher count, since the number should scale to what the user asked for.

For the cuts, give each subtask a distinct concern, component or question. Slicing per line or per file section is what the guidance steers away from. The example's cap, `MAX_TOTAL_SUBTASKS`, allows 200 subtasks in a single call during a normal run, but the mode reminder says to follow the problem's natural decomposition instead of the maximum.